Prompt caching, a Claude capability that speeds up responses when input tokens repeat, is regarded at Hebbia as key for follow-up questions, where users need rapid iterations on their analysis. Divya Mehta, Product Manager at the knowledge work platform, said in Anthropic's Hebbia case study: "With prompt caching, the minute users ask a follow-up question, we can load responses instantly."